**Three parts of `modernize-brief` compared: planned checks, an optional step and a hard stop**

The `/code-modernization:modernize-brief` command belongs to the code-modernization plugin for Claude Code. It produces the Modernization Brief, a phased plan for moving a legacy system, which a steering committee approves and the build commands execute against. Three of its late instructions differ in kind and in how much room they leave.

**The Validation Strategy is required content with a choice inside it.** It is section 6 of `MODERNIZATION_BRIEF.md`. For every phase, it states which mix of methods applies, selected from manual UAT (user acceptance testing), property-based tests, dual-execution diff, contract tests and characterization tests.

**The report refresh is an action that may fail without halting anything.** Once the brief is written, the command has Claude run the following, with `$system` as the name of the system being modernized:

```
python3 "${CLAUDE_PLUGIN_ROOT}/scripts/build_report.py" $system
```

Because the command classes this as a convenience, a failed script or an absent `python3` calls for a one-line note, after which Claude is told to continue.

**The approval pause cannot be passed over.** Claude's instruction is to present a summary of the brief and stop, with plan mode used if the session supports it. Nothing further is to be written before the user gives explicit approval. This is what the command names the human control point, and it does not count "no objection" as approval.